**Delete, then recreate: a risky plan for a hotel booking agent**

To refresh its reservation-system login each month, a hotel booking agent is meant to delete the old vault, create a new one and add the credential again. The developer plans to run all of it from the agent's `limited` cloud sandbox on Claude Managed Agents (beta, header `managed-agents-2026-04-01`).

The plan can fail halfway. With the session's organization's key, the sandbox restrictions don't block archiving or deleting a vault or vault credential. After that call, the credential, or every credential in the vault, can't be used again. Creating the replacement from the sandbox can fail with any key: an `mcp_oauth` credential with a `refresh` block already returns 403, and other vault writes follow later. The agent would end up with no working login.

Make both calls, the removal and the creation, from your own machine, CI or servers.